A single synthesized report drawn from data warehouses, the web and a company's internal sources can take ten minutes or more of agent runtime, with several sub-agents working under Claude's orchestration. Running that long consumes more tokens, which was the cost the platform had to offset. This describes the Deep Research agents built by Dust, as reported in Anthropic's customer case study of the company.